Sometimes removing a Slack channel from Claude Tag has to be handed to an organization owner, who does it in claude.ai. The sign is a `400` carrying no `error_code` from the beta Claude Tag API (Claude Enterprise only) on a channel that isn't a group direct message, which returns the same result and should be skipped. Clearing out plugins, skills, or channel managers won't help, since those never stop a removal. The cause is certain settings that an owner manages in claude.ai, a restricted runner pool among them.